`result.Result` can hold a failure even after a Claude Message Batches API batch has ended, so Anthropic Go SDK code switches on `result.Result.AsAny().(type)` with four cases: succeeded, errored, canceled and expired. An errored request whose error type is `"invalid_request_error"` must be fixed before resubmitting, while an expired request is resubmitted.

```go
switch r := result.Result.AsAny().(type) {
case anthropic.MessageBatchSucceededResult:
    fmt.Println(result.CustomID, "blocks:", len(r.Message.Content))
case anthropic.MessageBatchErroredResult:
    fmt.Println(result.CustomID, r.Error.Error.Type)
case anthropic.MessageBatchCanceledResult:
    fmt.Println(result.CustomID, "canceled")
case anthropic.MessageBatchExpiredResult:
    fmt.Println(result.CustomID, "expired - resubmit")
}
```